**Before uninstalling or resetting the MSIX package**

Uninstalling or resetting the Windows MSIX package of Claude Desktop on third-party (3P) affects its data locations differently. Whatever is at `%LOCALAPPDATA%\Claude-3p\` remains, sign-ins included. Data inside the package's own folders can be deleted and needs a backup beforehand. Two folders are at risk: `Local\Claude-3p\`, and `Roaming\Claude-3p\`, which can still contain data from versions before 1.5186.0. Both are under `%LOCALAPPDATA%\Packages\Claude_pzs8sxrjxfjjc\LocalCache\`.